Snowmaking at a ski resort is coordinated by an agent that polls pump and weather-station tools all night. The resort's software runs on AWS, and by morning the conversation is packed with readings that are hours out of date. The team has not settled which AWS route to Claude it will keep, and hesitates to replace its homemade pruning code with something that might exist on only one.

Context editing fits, and the choice of route does not limit it. The feature works in beta with the Messages API on all three Amazon options:

- Amazon Bedrock
- Amazon Bedrock (bedrock-runtime)
- Claude Platform on AWS

For the stale readings, the relevant strategy is tool result clearing, `clear_tool_uses_20250919`, which runs server-side before the prompt reaches Claude. Since the feature is beta on each of these platforms, requests need the beta header `context-management-2025-06-27`.